An agent that runs too slowly can be sped up by giving up either some score or some money. If a small quality loss is tolerable, tell the Claude agent that time matters and show it the elapsed time with each request; that reduces cost as well as duration. If the budget has room, accept double the standard token prices in return for output that arrives up to 2.5x faster in tokens per second. That second route is fast mode, which Claude Opus 5.5 and Claude Fable 5.2 enable through `speed: "fast"`.